A message that asks where a parcel is and also mentions a refund touches two categories, yet Anthropic's example routing prompt lets Claude give it only one. The prompt states that a request may have a single intent, the most applicable one. Claude's choices are `Order Tracking`, `Refund/Exchange` and `Support, Feedback, Complaint`. The prompt names these categories explicitly, each in its own `<intent>` tag, and groups them within an `<intents>` element.